The k12-check-for-understanding skill, from the anthropics/k12-teacher-skills repository on GitHub, builds a formative check of 1–3 items for a math standard and sets three rules for using the Learning Commons Knowledge Graph. First, calling the Knowledge Graph is mandatory whenever its connector is connected. Second, every call has to run before any item is designed. Third, Claude is told not to let raw results from those calls reach the chat.